Some companies use Claude on a Team or Enterprise plan and also run a Claude Console organization, and they want the same verified domains and the same single sign-on (SSO) configuration to cover both. Anthropic's SSO feature allows this by keeping the settings in an entity that multiple Claude or Console organizations can link to and share. That entity is called the parent organization.